Only a 12% saving would remain if Claude Haiku 5.5 billed every prompt at its rates for prompts up to 100,000 tokens. Under that assumption, summarizing a cached Messages API conversation at the default 150,000 tokens would cost $0.00206 USD per request, against $0.00181 USD when summarizing at 90,000. Anthropic's measured figure for the default, over the requests after the first compaction through the last one, was $0.00605 USD. Long context prices on prompts over 100,000 tokens explain the difference, and avoiding them is the main benefit of a 90,000-token compaction trigger.